**Claude's built-in browser: Mac only? And what about my phone?**

It isn't limited to the Mac. The built-in browser runs in Claude Desktop on macOS, Windows, and Linux, with Linux in beta. You can also use it from Claude on the web and on mobile, under one condition: the desktop app has to be online at the time. If you plan to use the built-in browser from your phone, leave Claude Desktop open and connected on your computer. On Team and Enterprise plans, your organization controls whether the built-in browser is turned on at all.